During code review on a home-renovation estimating tool, a reviewer stops at one line of a teammate's local test script for the Claude API:

```bash
-H "x-api-key: $(ant auth print-credentials --access-token)"
```

The teammate had reasoned that a secret is a secret, and had dropped the output of the `ant` command-line tool into the header the script already used. The reviewer is right to flag it. The `x-api-key` header is only for API keys. What `ant auth print-credentials --access-token` prints is a different credential: the access token of the active profile, which comes from signing in with `ant auth login`. It does not belong in `x-api-key`.

The fix replaces the line with an `Authorization` header that carries the access token as a bearer token:

```bash
-H "Authorization: Bearer $(ant auth print-credentials --access-token)"
```